**My test job takes ten minutes. Can Claude see partial output before it finishes?**

Yes, if your tool loop on the Claude API makes the call async, so that it keeps running after its first result. Send a progress update: a late result (a `tool_result` sent after the call's first one) whose `status` is `running`.

```json
{
  "type": "tool_result",
  "tool_use_id": "toolu_01",
  "content": "Job 12: 120 of 228 tests done so far. FAILED test_login",
  "status": "running"
}
```

Word the `content` so that it says the work is unfinished, as "so far" does here. Repeat the job ID in every update, but otherwise include only output that you haven't already sent.